Commands under the `beta:` prefix in the Anthropic CLI (`ant`) carry their own beta header. When such a command runs, the CLI sets the right `anthropic-beta` header on the Claude API request automatically. A developer using beta features from the shell therefore has no header value to look up or type, which is one of the conveniences that `ant` offers compared with `curl`.